A data-cleaning agent works through large vendor catalogs, and its developer wants to give each job an allowance instead of letting it run open-ended. The agent currently calls Claude through Amazon Bedrock, but the company can deploy elsewhere.

Task budgets are the Claude Platform feature to consider, and the current host rules them out: Amazon Bedrock does not support task budgets. Four platforms offer them in beta, namely the Claude API, Claude Platform on AWS, Vertex AI and Microsoft Foundry.

For a team that prefers AWS, the distinction between the two AWS offerings decides the matter. Claude Platform on AWS, which Anthropic operates, has the beta, while Bedrock lacks it. After moving the agent to a supported platform, the developer enables the feature by sending the beta header `task-budgets-2026-03-13`. Staying on Bedrock would call for a different approach.